**Q: Writing a lint check for our `SKILL.md` files before upload to the Claude API. Exact frontmatter rules?**

A: An Agent Skill's YAML frontmatter has two constrained fields.

For `name`:
- It has a maximum of 64 characters.
- Only lowercase letters, numbers and hyphens are allowed.
- XML tags are not allowed.
- It cannot contain the reserved words `anthropic` or `claude`.

For `description`:
- It must be non-empty.
- It has a maximum of 1,024 characters.
- XML tags are not allowed.

A name like `sales-report-2` passes. Your check should flag `sales_report` for the underscore, `SalesReport` for the capitals, and `anthropic-helper` for the reserved word. When the upload is a new version of an existing custom Skill, also confirm that `name` matches the Skill's existing name.